**Q: Getting a 404 when setting up a new Slack channel for Claude Tag. Why?**

The channel may have failed a confirmation step. Before the Set Up Slack Channel endpoint of the Claude API beta (POST `/v1/organizations/claude_tag/slack_channels`) sets a channel up, Claude's Slack app confirms three things with Slack: that the channel is in the workspace, that it is not archived, and that it is visible to the app. A channel that fails this confirmation returns 404. Check that the channel belongs to the workspace you intended, that nobody has archived it, and that Claude's Slack app can see it.